# Uploading files ahead of time with the Files API

Developers using the Anthropic API on Claude Platform have two ways to show Claude an image or a PDF. One is to encode the file as base64 data and place it directly inside a message. The Files API is the alternative: the file is uploaded beforehand, and messages afterwards only point to it.

The process has three parts. A separate API call sends the file, which may be an image, a PDF, a text file or another type. That call returns a file metadata object, and the object holds a unique file ID. Later messages carry the ID where the raw file data would otherwise have gone. With a photograph of a tree, for instance, the server puts the file ID in an image block next to the question "What do you see in this image?", and Claude answers "I see a tall tree", the same reply it gives when the raw image data is sent.

Two situations especially favor this approach. The first is repeated use, where one file is referenced in many messages. The second is size, where a large file would be cumbersome to pack into every request.

The Files API also has a role in the code execution tool, a server-based tool that lets Claude run Python code in an isolated Docker container. That container has no network access, so the Files API is the primary route by which data reaches the code and by which generated files come back out.